To verify a statement with the multi-agent research system in the anthropics/claude-agent-sdk-demos repository on GitHub, a user enters `/fact-check <claim>`, replacing `<claim>` with the text to be checked. This slash command exists for fact-checking claims and verifying information. Anyone who wants to read its prompt will find it in Anthropic's repository at the path `research-agent/.claude/commands/fact-check.md`.